**I'm nervous about reinstalling the sandbox Helm chart after GKE dropped `v1alpha1`. Won't that wipe everyone's workspace volumes?**

No. The reinstall procedure for the self-hosted Claude Managed Agents sandbox chart keeps existing sandboxes, their volumes, and the network policies. What it erases is Helm's history for the release. It also deletes the sandbox templates and warm pools, which Helm can't update, before running `helm install` again.

Plan for an interruption, though: until the reinstall finishes, no session can get a sandbox.

These guarantees apply to the reinstall procedure, which removes Helm's history by deleting its Secrets. Running `helm uninstall` is a different operation, and it does delete the sandboxes' network policies, so keep it out of the recovery.